The monthly tally at an interior-design marketplace says that Claude gained a connection in Slack and lost another, although the admin recalls only signing in again to refresh one tool's access.

That pattern is how the Claude Tag Activity Feed reports a credential of the `mcp_oauth` kind. When a sign-in replaces its secret, the feed records two changes: one credential was created and another was deleted. This differs from an `oauth2_authorization_code` credential, whose sign-in records `ccr_agent_proxy_credential_rotated` and keeps the `id`.

A tally that counts every creation as new access and every deletion as lost access misreports this refresh. The developer should allow for an `mcp_oauth` creation and deletion coming from a single sign-in, and read the Bundle's credential list to see what is stored now. The Claude Tag API is a beta for Claude Enterprise organizations only.